**Q: I'm squinting at the widget Claude made for my Android tablet. I assumed the size I picked when adding it is permanent. Do I have to start over?**

No, the size can be changed. Touch and hold the widget on your home screen, then drag its edges to resize it.

Text on a custom Claude for Android widget also follows your device's font size setting: it grows with the font size, but only where the widget has room for it. When the text is still too small, you have two fixes. Ask Claude for larger text, or use a larger widget size. Custom widgets are a beta feature on the Pro, Max, and Ultra plans.